**Finding the resolved defaults of a Bedrock agent's memory toolset**

The resolved default configuration for agent tools in the memory toolset of a Managed Agents agent on Amazon Bedrock amounts to two read-only values. A permission policy for tool execution is held in `permission_policy`, and a Boolean is held in `enabled`. Users of the public beta Anthropic Terraform provider (`anthropics/anthropic`) read both from the `anthropic_beta_bedrock_agent` data source, in the object named `tools.memory_toolset_20261030.default_config`.

```text
tools.memory_toolset_20261030.default_config.permission_policy
tools.memory_toolset_20261030.default_config.enabled
```